**Does rotating an image URL break preserved thinking?**

A new URL alone does not break it. For URL-sourced images and documents, the Claude API checks the content's bytes when deciding whether the history before a replayed `thinking` block is unchanged, and the URL string is not what it compares. An application that re-signs links can keep its earlier thinking as long as the new link returns identical bytes. If the content differs from what the first fetch returned, as after a re-upload of altered data, the check fails with pattern `image_url_resigned` and kind `media_content_changed`.